Taking over the rotation after a month away, an infrastructure engineer wants one place that lists what Claude runs automatically in the channel, and some assurance that the list is not out of date.

The On-Call Kit (anthropics/oncall-kit) provides the routine registry canvas, titled "Standing work in this channel", which can also be a pinned note. It is the at-a-glance version of the answer to "what routines are set up here?". Routine 4 in `templates/routines.md` asks Claude to keep it updated with each routine's name, schedule, one-line purpose, live/shadow status and last-changed date. For assurance, the weekly handoff includes a drift check, which verifies that the registry still matches what is actually installed in the channel. She can read the canvas for the overview and rely on that weekly check to catch mismatches.